**Can I keep a half-finished action in the email-agent demo's actions folder without it being loaded?**

Yes: start the file name with an underscore, for example `_draft-action.ts`. In the Actions Specification (v2) of the email-agent demo (anthropics/claude-agent-sdk-demos), the TypeScript method `ActionsManager.loadAllTemplates()` only picks up files in `agent/custom_scripts/actions` that end in `.ts` and don't begin with `_`:

```typescript
for (const file of files) {
  if (file.endsWith(".ts") && !file.startsWith("_")) {
    await this.loadTemplate(file);
  }
}
```

The method clears the template map before it reads the directory, so a file you rename with an underscore is gone from the map after the next load. It returns an array holding the `config` of every action template (the reusable definition of a one-click action) that it loaded.